# Pairing dialogue: borrowing a colleague's self-hosted Claude Managed Agents server

*Mira operates a self-hosted Claude Managed Agents server. Tom has only used Anthropic's hosted Managed Agents service.*

**Tom:** Is there a new API for me to learn?

**Mira:** No. The server that I run exposes the same API as the hosted service. Your base URL becomes my server's address, and the key is a server API key instead of a Claude API key.

**Tom:** How did we get this in the first place?

**Mira:** You request access through your Anthropic account team. Someone who belongs to a Claude Console organization that already has access just signs in to the Claude Console and switches to that organization.

**Tom:** You run the server, so what must I collect from you?

**Mira:** Two pieces of information: the address, and how to authenticate. Ask any operator the second question, because some of them use single sign-on. Install the latest `ant` CLI on your machine too.

**Tom:** I have Python scripts on the official SDK and a few cURL snippets.

**Mira:** The SDK, cURL and `ant` can all call the server. The SDK and `ant` take the address from `ANTHROPIC_BASE_URL` and the key from `ANTHROPIC_API_KEY`. Raw HTTP requests have `https://api.anthropic.com` written in the URL, so swap it for `$ANTHROPIC_BASE_URL`.

**Tom:** Then I open the browser console and watch my session run?

**Mira:** The console on the server lists them: select **Sessions**, then the one you want. One catch applies. When a session was started with the server API key, only administrators see it there.